A customer success director wants an assistant to search months of chat history for him, but he is unsure what to put in the request so the results are usable.

Steph Soderborg of Anthropic's product strategy and operations team front-loads her instructions to Claude Tag, the product that brings Claude into Slack. Anthropic's August 28, 2026 article describes a feature-request consolidation in which she gave Claude three things: the search targets, a one-sentence definition of a match, and a pasted example of the output she wanted, which was a seven-entry list from a previous launch. This is her regular habit. She works with Claude in a private channel and sends full instructions up front, covering where to search, what counts as a match, and usually an example of the output format.